Flourish Connector, the Claude marketplace plugin listed as "Flourish", takes two inputs from the user: the data, and a description of the insight to highlight or the story to tell. Its listing says that it then carries out four steps. It chooses a suitable template, prepares the data, creates the visualization in the user's Flourish account, and hands back an edit link.